**Feature-flag rollback and replayed thinking**

*We had a flag that left early thinking blocks out of our Claude API requests. We're turning it off today, so open conversations will get those blocks back from the database. More original history can only help, right?*

No, this one backfires. Under preserved thinking, where the API verifies the thinking blocks you send back, leaving out the oldest blocks is allowed, but restoring a removed block is not safe. Putting it back invalidates the thinking blocks that were produced while it was gone. If a block was absent during turns 8 to 12, reinserting it at turn 13 invalidates the thinking from turns 8 to 12. Keep the omission in place for conversations that already ran with it, and apply the rollback to new conversations.